Analytics chat, Claude's Enterprise plan feature for asking about usage in plain language, reports on one organization only. Results are always scoped to the organization you're signed into. Cross-organization comparisons aren't available, so a question that sets your organization's spend or active users against another organization's can't be answered there.